`power-bi-refresh-triage` is a diagnostic skill in Power BI Skills - Automations.app, a plugin in the Claude marketplace. The plugin's listing describes it as diagnosing refresh failures in Power BI semantic models. Stale reports, gateway issues, and source changes are the other three problems that the description places within the skill's scope.